"Affected parties" and "Data inputs", Sections 2 and 3 of the aia-generation skill's default AI impact assessment template, demand specifics. The "Harm if wrong" entry must give the most realistic worst case, "specific, not generic", and data categories must be specific fields, not "user data". Other entries record who the system acts on, its scale, any vulnerable groups in scope, whose personal data is used, whether data leaves the perimeter to a vendor, and how the model was trained (company data, foundation model, or fine-tuned). The skill belongs to the ai-governance-legal plugin in anthropics/claude-for-legal.